With a youth football league's scheduling tool half built, its developer settles on Claude Sonnet 5.5 and wants to know what to read before writing the system prompt. The order on Claude Platform is fixed: read the prompting guide for the chosen model first, then apply the general techniques in Anthropic's "Prompting best practices" guide.

Eleven models have a prompting guide of their own: Claude Fable 5.2, Fable 5.1, Fable 5, Sonnet 5.6, Sonnet 5.5, Sonnet 5, Opus 5.6, Opus 5.5, Opus 5, Opus 4.8 and Haiku 5.5. Each guide describes where that one model behaves differently and what to change in the prompt.

For the league tool, the developer opens "Prompting Claude Sonnet 5.5" and then moves on to the general techniques. If the tool later switches to Claude Haiku 5.5, the first stop becomes "Prompting Claude Haiku 5.5".